An engineering manager at a retailer has blocked a whole tool and one MCP server for her team through managed settings. She asks whether a developer's plugin could put either back in front of the model by adding an entry under the same name.

Claude Code's sec-default mod, the built-in plugin that keeps an organization's policy out of reach of plugins a person installs, handles this at `tool.list`. That event's answer is the session's tool pool. A `permissions.deny` rule of managed settings that is a whole tool, or that names a server, takes the matching tool off the answer. A name that a hook added and that reads as the denied tool comes off too.

This holds in every case but one: `allowModsToOverrideDenyRules`.